**`invalid_request` for a user profile with too many connections**

`invalid_request` from the Claude Platform OAuth (beta) revocation endpoint doesn't always indicate a bad parameter. It is also returned when a user profile has too many connections for one request to handle. Such a request might already have ended some of the connections before it was refused. To end the rest, send a revocation request for each `connection_id`, the `ocon_` ID of a single connection.